The Benchling integration in Claude suits program leads who need automatically generated reports combining Benchling study results with external context or public data, giving them a clear view of progress and next steps. It also suits R&D leaders and executives who require portfolio-level insights to spot trends across programs and to benchmark against public industry data.